To see another participant's video in the Zoom Video SDK for Windows, subscribe through that participant's Canvas (SDK-rendered) or Pipe (raw frames), for example with `remoteUser->GetVideoCanvas()->subscribeWithView(hwnd, ...)`. The video helper can't do this job, since `sdk->getVideoHelper()->startVideo()` and `sdk->getVideoHelper()->stopVideo()` act on your own camera and not on other people's. The partner-built Zoom plugin's guide states this as a rule: helpers control only your own streams.